**Q: Can I pick which model does the safety checking when Code runs in Auto mode on Claude Desktop on 3P?**

Yes, with the `autoModeClassifierModel` key. Claude Code has a built-in safety check in **Auto mode**, and this Claude Desktop on 3P key sets the model for that check in Code sessions, until that check ends. Be aware that it doesn't always have the last word. Claude Code managed settings that set `CLAUDE_CODE_AUTO_MODE_MODEL` can take priority over it, so if your organization also deploys Claude Code managed settings, look there for that variable before assuming the Desktop key decides. Whether Auto mode is on or off is a separate matter, controlled by `autoModeEnabled`.